**A small sample that prices but does not judge**

About twenty Claude API requests, distributed across a workload's task types, reveal whether a candidate configuration is accepted, how many tokens it uses and how many seconds it takes. Nothing else is read from them. That sample, the acceptance check, prices each non-baseline configuration in a measured latency search once the baseline run is done, while the baseline uses its own measured cost per request. Actual stage costs then update the price, and the plan names dollars or minutes as the limit that binds.